# The macOS Troubleshooting Guide in the Zoom Plugin's Video SDK Skill

Anthropic's `knowledge-work-plugins` repository on GitHub contains a partner-built Zoom plugin, stored under `partner-built/zoom-plugin`. Its README describes it as a Claude plugin for planning, building and debugging Zoom integrations. One of its reference files is a troubleshooting guide for macOS apps that use the Zoom Video SDK. The file is titled "macOS Common Issues" and lives at this path:

```
partner-built/zoom-plugin/skills/video-sdk/macos/troubleshooting/common-issues.md
```

The guide sorts problems into four categories: a session join that fails, a camera, microphone or share function that is unavailable, a mismatch in rendering or participant state, and trouble with frameworks or loading. Each category has two short lines of advice. Two of the categories are described below.

**Framework and load issues.** The guide points to the build configuration. A developer should validate the embed/sign settings in the Xcode target, meaning the target's settings for embedding and signing the framework. The second check is compatibility, and it has two parts: the architecture and the minimum macOS version.

**Session join failures.** Here the guide points to authentication. The first step is to verify that the token is valid and to look at its expiration. The second is to confirm that the app and the backend use matching Video SDK credentials, which means comparing both sides of the integration instead of examining the app alone.

The two categories send a developer to different places. A load problem leads to Xcode and version compatibility, while a join problem leads to the token and the credentials shared between app and backend.